**Since a fallback happened, the SDK thread helper has uploaded my entire conversation on every turn. Bug?**

That is expected. After a fallback response on a Claude API message thread (beta), the helper takes the "same request again" route: a new create request with the full conversation and with `model`, `fallbacks`, and the other parameters left as they were. You can do the same by hand.

The new thread is stored only if the model you asked for answers. If a fallback model answers again, nothing is stored and the step repeats on the following turn. Sticky routing, which might send create requests that include `fallbacks` directly to the fallback model for about an hour, can make that happen turn after turn. The alternative is a new thread on the fallback model.